Prefetching is a latency technique for agents built on the Claude API. It applies when your code already knows which tool call the model will make first. Your code makes that call itself, outside the agent loop, and places the result in the first user turn, which saves the model one round trip. An insurance agent whose tasks all begin with `get_claim` for the claim named in the request can have that record supplied up front. Prefetching is recommended for whatever lookup a task always does first, at the cost of added input tokens.